**Troubleshooting the bioRxiv connector for Claude**

*The bioRxiv tools are missing in Claude Code.* Check that all four setup steps were completed in order. The marketplace is added first, and the plugin is installed from it:

```
/plugin marketplace add anthropics/life-sciences
/plugin install biorxiv@life-sciences
```

A restart of Claude Code follows the install. After restarting, run `/mcp` and confirm that the server is connected.

*You are unsure which settings page to use in the Claude app.* There are two paths. An individual user opens Settings > Connectors, finds "bioRxiv" and clicks "Connect". To add the connector for an organization on a Team or Enterprise plan, an Owner opens Admin settings > Connectors, clicks "Browse connectors", clicks "bioRxiv" and clicks "Add to your team".

*You want medRxiv and see only the name "bioRxiv".* The bioRxiv connector reaches both preprint servers, which openRxiv operates. medRxiv specializes in clinical and health research, while bioRxiv covers basic research in more than 25 life science disciplines and holds over 310,000 preprints.

*Publication tracking shows no medRxiv results.* The connector has two similar tools. The search_biorxiv_publications tool gives simplified tracking of publication outcomes for bioRxiv only, and it excludes medRxiv. The search_published_articles tool tracks preprints that moved on to peer-reviewed publication, returning the original preprint DOI, the published journal DOI and publication dates, which supports analysis of preprint-to-publication timelines. When the topic is clinical, state in the prompt that medRxiv preprints should be included.